The Chief of Staff breakout of Anthropic's agent-sdk-workshop suggests test prompts to try beyond its default board meeting prep task. One of them states a preference, "I prefer one-line bullets, not full sentences. Remember that.", and is meant to be followed by running the agent again. The others ask the agent to prep for the Ironvane Freight Systems call on Thursday, to draft a follow-up email to Morgan Lee after that call assuming it went well, and to name tomorrow's hardest board question with an answer.